Invoices & Payments for GoHighLevel, a MakeBox plugin in the Claude plugin marketplace, states its plan terms in one sentence: "One MakeBox plan covers all the tools and all MakeBox plugins for GoHighLevel." By that statement, the same plan applies both to the tools, which the listing counts at more than 700 actions, and to any other MakeBox plugin made for GoHighLevel.